**Do I have to set the RTMS timeout and retry variables before anything will work?**

No, they are optional. The RTMS reference in the partner-built Zoom plugin for Claude (anthropics/knowledge-work-plugins) puts them under the heading "Connection tuning (optional)", apart from the standard credential keys. It lists seven of them: three for the connection, two for reconnecting, and two for keepalive.

- `RTMS_CONNECTION_TIMEOUT_MS`
- `RTMS_CONNECTION_MAX_ATTEMPTS`
- `RTMS_CONNECTION_RETRY_DELAY_MS`
- `RTMS_RECONNECT_MAX_ATTEMPTS`
- `RTMS_RECONNECT_BASE_DELAY_MS`
- `RTMS_KEEPALIVE_INTERVAL_MS`
- `RTMS_KEEPALIVE_TIMEOUT_MS`

The reference gives only these names and does not list default values for them.